**`error.details.error_code` in Update Environment responses**

`error.details.error_code` is the place in the response body where the Claude API's beta Update Environment method reports its specific error codes. Among them are `claude_code_key_creator_not_member` and `organization_on_hold`, each returned with HTTP status 400. The others are `environment_archived` and `invalid_config_type_change` (400) and `environment_update_disabled` (403). Besides these codes, the method can return the general HTTP errors that any Claude API method can return.